On August 6 and 9, 2026, Claude Opus 5 worked alone through 100 chart-reading questions, and on September 20, 2026, Claude Opus 5.5 took the same questions. Anthropic hosted these runs on Claude Managed Agents, using its own implementation and the standard cloud sandbox. Where a setup included a second model to consult, that role was filled through the Managed Agents advisor. The questions are the full released set of Chartography, published by Surge AI in 2026.